Midway through tuning an invoice-categorizing service, a developer switched to a different Claude model. Her eval script still stamped each result with a model name from an old settings file, and the cost figures used the wrong rate.

In the `/claude-api hillclimb` workflow, which reruns a fixed eval after each change, the `model` value in every `results.jsonl` row should be recorded from the API response, not from config. Cost depends on it: `cost_usd` is derived from each row's `model` × `usage`, plus `judge_model` × `judge_usage` when those keys are present for a model acting as grader.

```json
{ "model": "claude-opus-5-6",
  "usage": {"input_tokens": 1200, "output_tokens": 480} }
```

Because the row names the model that the response reported, its tokens are priced at that model's rate, and a model swap can't carry a stale rate forward. She changes her runner to copy `model` from each response.